An online furniture store has a support agent that reads customer tickets and can also modify orders. The developer worries about a ticket that says, in effect, "cancel every open order." Anyone can write a ticket, so that text is untrusted input, and the agent that reads it holds a tool able to do real damage.

Claude Managed Agents (beta) has three controls for untrusted input steering an agent:

- **The smallest tool set.** Give the agent only the tools its job needs.
- **Untrusted input kept away from powerful tools.** Ticket text and the ability to cancel orders should be held apart.
- **Approvals for risky actions.** An action such as a cancellation goes through approval.

Applied together, these limit what a malicious ticket can accomplish if it does steer the agent. They lower the risk without removing it.